An administrator notices an ID in the **Account** filter of the Claude Console's **Usage** page that nobody on the team created. It is absent from the team's own service accounts, and the Admin API's service account endpoints don't return it. Grouping the page by **API key** shows its usage as **Managed Agents**. This describes the Anthropic-created service account (`svac_...`), one of which is made in every workspace where Claude Managed Agents (beta) sessions run.